**Catching an under-resourced Claude Managed Agent before it runs**

An agent told to look things up online cannot do so unless `web_search` / `web_fetch` has `enabled: true`. Similar gaps arise in Claude Managed Agents when a verb in the job has no tool or MCP server behind it, when a repo mount or MCP server lacks a credential, or when the networking choice blocks a needed host. A referenced file, repo or dataset may also be unmounted, or completion may be impossible to verify. Reading the job one clause at a time for these gaps is the viability check.